Reading through his company's advertising standards, Daniel finds a line that no simple keyword or number check could settle: ads may show "no one who looks under 25". He wonders whether an automated translation of the policy would just skip it.

In Anthropic's "Content policy enforcement with Claude" cookbook, the compiler is the stage where Claude turns policy clauses into rules, and it treats difficult clauses in two ways.

A clause that needs judgment, and the cookbook uses exactly that age example, becomes a judged field. Such a field gets its answer during extraction, when Claude reads the submission's text and image. A clause that can't be checked at all is listed as uncompilable instead of being quietly dropped. Daniel can read that list to see which parts of his standards the ruleset does not cover.